# Recipe: a Monday report of failed triggers

**Goal.** Print every trigger of a Claude Managed Agents scheduled deployment (beta) that did not produce a session, using the Python SDK.

**Background.** A scheduled deployment starts agent sessions on a cron schedule and leaves a deployment run record for each attempt. The `has_error=True` filter narrows the list to attempts that failed.

```python
for run in client.beta.deployment_runs.list(
    deployment_id=deployment.id,
    has_error=True,
):
    print(run.created_at, run.error.type, run.error.message)
```

**What a failed run contains.**

```json
{
  "type": "deployment_run",
  "id": "drun_01abc124",
  "deployment_id": "depl_01xyz",
  "trigger_context": { "type": "schedule", "scheduled_at": "2026-05-09T00:00:00Z" },
  "session_id": null,
  "error": {
    "type": "environment_archived_error",
    "message": "environment `env_01abc` is archived"
  },
  "agent": { "type": "agent", "id": "agent_01ghi789", "version": 3 },
  "created_at": "2026-05-09T00:00:01Z"
}
```

Here `session_id` is `null`, and the message names the archived environment, `env_01abc`. The `trigger_context` shows that the schedule caused the attempt and for which time, `deployment_id` identifies the deployment, and the `agent` object shows that version 3 of `agent_01ghi789` was involved.

**Grouping the report.** The `error.type` value gives the reason session creation was rejected, which makes it a convenient grouping key. Possible values include `environment_archived_error`, `agent_archived_error` and `session_rate_limited_error`. These are examples and not a complete list, so the report should also handle other types.

**Variation: the full history.** Dropping the filter returns successes and failures together. One expression then summarizes either outcome, giving the session ID for a success and the error type for a failure:

```python
for run in client.beta.deployment_runs.list(
    deployment_id=deployment.id,
):
    print(run.created_at, run.session_id or run.error.type)
```